Managed Agents on Claude Platform always runs with thinking on, and it offers no setting that turns thinking off. The control available there is effort, which is lowered on the agent's model to get faster or cheaper responses. The Messages API is different: on select models, a request can turn off thinking by setting `thinking.type` to the value that the model accepts, such as `"disabled"` for Claude Haiku 5.5 at `high` effort or lower.